**The computer use executor's checks before and after an action**

The executor is the application code that runs Claude's computer use calls. Before an action, it confirms the request is safe and valid. This Python check rejects an off-screen click:

```python
display_width, display_height = 1024, 768

def validate_action(action_type, params):
    if action_type == "left_click" and "coordinate" in params:
        x, y = params["coordinate"]
        if not (0 <= x < display_width and 0 <= y < display_height):
            return False, "Coordinates out of bounds"
    return True, None
```

Afterward it pauses briefly, for example `time.sleep(0.5)` following a click, so the UI can update. It also records each action for troubleshooting with a line like `logging.info(f"Action: {action_type}, Params: {params}, Result: {result}")`.